Calling a tool name that the active Zoom MCP server lacks, or sending a request to the wrong one of Zoom's MCP servers, produces the same failure. Recovery in the Zoom plugin for Claude starts with running `tools/list` again and adopting the names it currently returns. Requests about Zoom Docs belong on the dedicated Docs MCP server, and Whiteboard requests go to the plugin's whiteboard skill. The failure shows up as code `-32602` with the text `Can not found tool: ... in this MCP Server`.